**Context editing is not an edit**

Context editing and threshold compaction, when the Claude API performs them itself, never count as edits for preserved thinking. That check, active on models like Claude Haiku 5.5 and Claude Mythos 5.1, matches each `thinking` block's `signature` against the conversation in the form the client submitted, so the API's own context management falls outside the comparison. The exemption does not extend to the client: compaction or truncation done in application code rewrites earlier turns and breaks the match.